**Q: What does the struct for a remote MCP server look like when creating an agent with the Anthropic Go SDK? I can't guess the type name.**

The type is `anthropic.BetaManagedAgentsURLMCPServerParams`. Claude Managed Agents takes a slice of these in the `MCPServers` field of `anthropic.BetaAgentNewParams`, which you hand to `client.Beta.Agents.New`. Each entry describes one MCP (Model Context Protocol) server with two values, a `Name` and a `URL`:

```go
agent, err := client.Beta.Agents.New(ctx, anthropic.BetaAgentNewParams{
    Name: "GitHub Assistant",
    Model: anthropic.BetaManagedAgentsModelConfigParams{
        ID: "claude-opus-5-6",
    },
    MCPServers: []anthropic.BetaManagedAgentsURLMCPServerParams{{
        Name: "github",
        URL:  "https://api.githubcopilot.com/mcp/",
    }},
})
```

Leave credentials out of these entries. Tokens for that URL are stored in a vault, and the vault gets attached to the session.